Priya is writing a desktop client that connects to Model Context Protocol (MCP) servers, and she has been keeping a README list of what her app can handle. She wants servers to read that list in a structured form.

In MCP schema version 2026-07-28, the `ClientCapabilities` interface describes the capabilities a client may support. All five of its fields are optional: `experimental`, `roots`, `sampling`, `elicitation` and `extensions`. Both `roots` and `sampling` are deprecated as of 2026-07-28 (SEP-2577), though they remain in the specification for at least twelve months. The set is not closed, so any client, Priya's included, can define additional capabilities of its own.

In a `server/discover` request, the object travels inside `params._meta`:

```json
{
  "_meta": {
    "io.modelcontextprotocol/protocolVersion": "2026-07-28",
    "io.modelcontextprotocol/clientInfo": {
      "name": "ExampleClient",
      "version": "1.0.0"
    },
    "io.modelcontextprotocol/clientCapabilities": {
      "elicitation": {}
    }
  }
}
```